**Life of a `get_weather` call under the Claude Managed Agents session tool runner**

A custom tool is defined on the agent and executed by your application. This one sits in the agent's `tools` array, with `permission_policy` next to `input_schema` rather than inside it:

```json
{
  "type": "custom",
  "name": "get_weather",
  "description": "Fetch current weather for a city.",
  "input_schema": {
    "type": "object",
    "properties": {
      "city": { "type": "string", "description": "City name" }
    },
    "required": ["city"]
  },
  "permission_policy": { "type": "auto" }
}
```

The session tool runner, offered by the Python, TypeScript and Go SDKs, executes such calls on your behalf. Use the latest SDK before setting `auto` or `always_ask`, because an older one can run even a denied call.

**Emission.** The session emits `agent.custom_tool_use` with the `city` input.

**Permission.** The `auto` policy can evaluate a call to `ask`. The runner does not make that decision. Your own event loop allows or denies each `ask` by sending a `user.tool_confirmation`.

**Queueing.** Calls run one at a time. If the session uses async tools or subagents and several weather lookups can safely overlap, raise `max_concurrent_calls`.

**Execution.** The call has 325 seconds. In Go, `ToolTimeout` changes that limit.

**Interruption.** Should the process die while `get_weather` is running, the tool runs again. A second weather lookup does no harm, but a tool that sends a message or creates a record has to be written so that repeating it is safe.

For a client that real users depend on, a tool with approvals such as this `auto` one calls for the reference custom tool loop instead of the runner.